Before handing off a research task, an analyst named Wei wants to know whether the assistant in his Slack channel can open a particular report online. He starts drafting a message to the workspace admin asking which websites are permitted.

A quicker check exists. Claude Tag, Claude working in a Slack workspace, can report on its own access in that channel. Wei pastes the link and then sends:

```text
@Claude can you read the doc I just linked?
```

The answer is either a yes or "that site isn't allowed here." This matters per channel, because an admin allows sites for a given channel, and a file behind someone's own login is reachable if that person has allowed Claude to use their connectors. If Wei gets the refusal, he then has a specific site to bring to the admin.